**Q: I've built rules engines for years. In the Claude Cookbook moderation pipeline, where do I control how subjective the model's input gets?**

In the extraction schema, which you write yourself. The guide "Content policy enforcement with Claude" treats the schema as the contract between the model and the rule engine: the complete set of facts that can be known about a piece of content. Some fields are objective, such as the boolean `price_or_rate_shown`. Others are bounded judgments, such as `text_coverage`, which can only be `low`, `medium` or `high`. By choosing the fields and their types, you decide how much judgment to allow. The ad-creative example has 17 fields, and everything else in the pipeline builds on them.